**Q: So my employer has rights to the IP I create, and I'd love to contribute to claude-tag-plugins anyway. What does the CLA expect from me?**

Section 4 of the claude-tag-plugins Individual Contributor License Agreement (CLA) v2.2 has you represent that you are legally entitled to grant the license. If your employer has rights to intellectual property you create that includes your Contributions, you also represent that one of three things is true:

- You have received permission to make Contributions on behalf of that employer.
- Your employer has waived those rights for your Contributions to Anthropic.
- Your employer has executed a separate Corporate CLA with Anthropic.

The three are alternatives, so any one of them satisfies the representation.